**You broke the prefix on purpose and nothing was reported**

Your test added a system prompt mid-session, sent `"drop_block"` with the `thinking-binding-controls-2026-08-01` beta header, and got an empty `input_transformations` array from the Claude API. Look at the message history and see whether any `thinking` block is in it, since the prefix check applies to those blocks. Guard against this early by using harder prompts and confirming thinking in the first response. On `claude-sonnet-5-6`, as on other models run with it, an easy prompt can be answered with no thinking under adaptive thinking.